The account-research skill of the Common Room plugin, part of Anthropic's knowledge-work-plugins repository, defines five buying-committee roles: Champion, Economic Buyer, Technical Evaluator, End User and Gatekeeper. When assigning a contact to one of them, Claude is told to use the contact's Spark persona, which comes from Common Room's Spark research, if it is present. Without a persona, Claude infers the role from the contact's title and activity and must say that the role is inferred.